**Where does the GitHub MCP config go when a subagent is the one calling it? Python, please.**

In the subagent's own definition. Claude Managed Agents (beta) scopes MCP servers to each agent, so the subagent declares both the server and an `mcp_toolset` naming it, and the lead only lists the subagent:

```python
research_agent = client.beta.agents.create(
    name="researcher",
    model="claude-haiku-5-5",
    mcp_servers=[
        {"type": "url", "name": "github", "url": "https://api.githubcopilot.com/mcp/"},
    ],
    tools=[{"type": "mcp_toolset", "mcp_server_name": "github"}],
)

lead_agent = client.beta.agents.create(
    name="lead",
    model="claude-opus-5-6",
    tools=[{"type": "agent_toolset_20260401"}],
    multiagent={
        "type": "multiagent_20261001",
        "subagents": {
            "type": "enabled",
            "predefined_agents": [{"type": "agent", "id": research_agent.id}],
        },
    },
)
```

To authenticate, pass a vault holding the GitHub credential in `vault_ids` when you create the session. Note that `multiagent_20261001` isn't available on Amazon Bedrock.